**Stuck partway through registering a GitHub Enterprise host for Claude Tag**

*Q: I've been working through the Enterprise Server instructions all afternoon so that Claude Tag can see our repos, and I can't finish registering the host. I figured an admin could do the whole thing alone. Am I missing a button somewhere?*

You may not be missing anything. Registering a GitHub Enterprise host with your Claude organization isn't fully self-serve. The right starting point is the Claude Code GitHub Enterprise Server guide, because Claude Tag and Claude Code share this setup, and the guide covers creating and registering the GitHub App on your own instance. If the guide doesn't get you all the way through, raise the registration with your account team.